A bookkeeper who helps several contractors wants to see what an owner would actually get after asking Claude why online ratings slipped. Anthropic's knowledge-work-plugins GitHub repository has a file for that. In the small-business plugin, the review-reputation skill includes `reference/examples/example-report.md`, a worked example report for a sample business called Okonkwo Mechanical. It opens with the owner, Ray Okonkwo, asking: "What are people saying about us? Our Google rating dropped and I don't know why." HubSpot, PayPal and Gmail are connected in the example, and Shopify is not. The report then shows how the skill answers him for Apr 28 to Jul 27, 2026, a window in which the Google rating is 4.3 across 34 reviews, down from 4.6 in the prior 90 days.